`pulse_compute.py`, the compute engine of the `morning-plant-pulse` skill in Claude for Manufacturing, writes three files. `figures.csv` has one row per number with its filter, `pulse_model.json` holds everything the page shows, already computed, and `day_records.json` has one day record per covered day. The skill tells Claude to build the page from `pulse_model.json`, quote `figures.csv`, and never recompute, retype or round a number it holds. Claude keeps judgment over the wording, which exceptions are significant, the reschedule move and the publish.